# Questions and Answers on MCP Error Codes (Specification 2026-07-28)

**Which codes signal general protocol failures in the Model Context Protocol (MCP)?**
MCP adopts the standard JSON-RPC 2.0 codes for these: `-32700` and the range `-32600` to `-32603`.

**How does MCP treat the range `-32000` to `-32099`?**
JSON-RPC 2.0 reserves it for implementation-defined server errors. MCP splits it into a legacy portion, `-32000` to `-32019`, and a portion reserved for the MCP specification, `-32020` to `-32099`.

**Which code is `UnsupportedProtocolVersion`?**
It is `-32022`. The other two codes defined in this version are `-32021` for `MissingRequiredClientCapability` and `-32020` for `HeaderMismatch`. Only the specification may define codes in the reserved portion. Emitting an undefined one is prohibited, and so is using a defined one with a different meaning.

**The code `-32042` falls in the reserved portion. May a server send it?**
Not under 2026-07-28. It stood for URL elicitation required in version 2025-11-25 only. Codes from earlier versions remain reserved and will not be reused.

**What does a 2026-07-28 server return when a resource is not found?**
It returns `-32602`, which replaced the `-32002` used in 2025-11-25 and earlier. Implementations of the current version MUST NOT emit `-32002`, although clients SHOULD still accept it from servers on earlier versions.

**Is there a code for a request timeout raised inside an SDK?**
No. Errors that are purely local to an implementation have no assigned codes at present, though future versions may define standard ones in the reserved sub-range. An implementation that reports such errors in JSON-RPC-shaped structures should make sure they cannot be confused with errors sent by the peer.